The "Export" button gets a Claude artifact made from a template out of Claude, and the available formats depend on the type of artifact. Docs export to Word, PDF, Markdown, and Google Docs. Decks export to PowerPoint and PDF, or go straight to Google Slides as editable files. Designs export as a .zip, PDF, PowerPoint, or standalone HTML, or go straight to another tool. Animations export as MP4 video.